**What is the scvi-tools skill, and where does it live?**

The scvi-tools skill is one of the analysis skills in the Bio-Research plugin, which Anthropic publishes in the GitHub repository anthropics/knowledge-work-plugins. Its definition is the file `bio-research/skills/scvi-tools/SKILL.md`. The skill provides guidance for single-cell analysis with deep learning, built around scvi-tools, which the skill calls "the leading framework for probabilistic models in single-cell genomics." That description is the skill's own claim about the library. In practical terms, the skill file offers tables for choosing a model, pointers to reference files for each workflow, and command-line scripts for common steps. The Bio-Research plugin that contains it can be used with Cowork or installed directly in Claude Code.